Less than an hour separated a client's urgent request for a customization from a solution that was ready to hand over, and no code had to change. Claude, tagged in Slack, had examined the code together with an engineer and established that the request could be met without modifying it, after which a teammate prepared the solution. The Claude Tag guide for startups reports this case from Valence, the company that offers the AI coach Nadia.